Server-side checks in Claude Code's auto mode need a request to reach the server and results to come back. Removed or altered headers and discarded unfamiliar request fields can block the first leg, and edited responses can block the second. When either breaks, Claude Code may report that "this session isn't eligible." The component usually responsible is an LLM gateway or proxy in the path, and the notice states which one whenever the configuration or the responses reveal it.